**Is the job done or still going? The answer decides the edit**

Claude's response was left out of `messages`, and news arrives for an async call whose opening block is still in the last `user` message. If the job is done, the application swaps that block for the outcome alone, retaining what identifies the work. If the job is still going, the block isn't touched. The application either holds the output until the final result or, to be quicker, sends the request again and passes the output as a late result once Claude responds. These Claude API rules apply to a call's first running result.